**Our model traffic goes through an internal gateway that has its own tokens. Does the self-hosted Claude Managed Agents server have to log in to the model with an Anthropic key?**

It doesn't. The server authenticates its model calls with what is called the inference credential, and that can take different forms. A Claude API key is one example. Your cloud provider's credential is another, and so is the token that your model gateway accepts, which fits your setup.

The choice exists because self-hosted Managed Agents lets you pick the inference provider. Calls go to the Claude API by default, and they can instead go to Amazon Bedrock, Claude Models on Google Cloud (Google managed), Microsoft Foundry, or your own gateway. The server holds this credential, and applications and workers don't need it.